**Writing `data/connect-token` with the right mode and owner**

The file `data/connect-token` gives a Docker Compose stack for a Claude Enterprise MCP tunnel its connect token, so it must exist before the stack starts. It takes mode `0400`, with `65532` as both owner and group. Run this in bash or zsh from the deployment directory:

```bash
(
  sudo -v && printf 'Connect token: ' && read -rs TOKEN; echo
  [ -n "$TOKEN" ] && printf %s "$TOKEN" |
    sudo install -m 0400 -o 65532 -g 65532 /dev/stdin data/connect-token &&
    sudo ls -l data/connect-token
)
```

A good listing shows the current time and a size greater than zero. Then run `docker compose up -d`.